**Q: I just joined a lab that does single-cell work, and a colleague mentioned the 10x Genomics Cloud extension for Claude. I got the impression you can actually start pipelines just by chatting with Claude, and then keep an eye on them the same way. Have I understood that correctly?**

You have. The 10x Genomics Cloud extension, listed in the Claude plugin marketplace, enables Claude to interact with the 10x Genomics Cloud platform. Its listing says that it allows users to "launch, monitor, and manage single-cell analysis pipelines directly through conversation." Starting a pipeline, watching it and managing it are therefore all things a user can ask for in a conversation with Claude.